Oluwaseun, an engineering director, is happy to get help collecting what his reports did this quarter. He is not comfortable with an AI tool deciding who exceeded expectations; he considers that call his own and wants drafts that leave it open.

Claude Cowork can be told exactly that in the prompt. When asking for performance review drafts, he includes the line:

```
Flag where I need to add my own judgment; do not write the rating.
```

Stating that the rating belongs to the manager tells Claude where its job ends. The draft gathers the evidence, organizes it, and stops there. Oluwaseun receives one draft per engineer, looks at the places flagged for his judgment, adds his assessment and sets each rating himself.